**View, create, str_replace or `file_not_found`**

Text editor code execution in the beta Claude Messages API returns a different result shape for view, for create and for str_replace, plus a fourth shape for errors. The error shape is `text_editor_code_execution_tool_result_error`, and `file_not_found` is one of its five codes. The remaining four are `execution_time_exceeded`, `too_many_requests`, `unavailable` and `invalid_tool_input`. A client finds whichever shape was sent in the `content` field of the response block `text_editor_code_execution_tool_result`.